A home-brewing advice bot has two code paths: one function opens a conversation and another handles replies. Only the first was updated to let the API route declined questions to another model.

That setup is incomplete. Server-side fallback, the beta Messages API feature that retries a refused request on another model, has to be requested on later turns too. Keep both the beta and the `fallbacks` field on every request in the conversation. One shared Python helper covers both paths:

```python
client = anthropic.Anthropic()

def ask(messages):
    return client.beta.messages.create(
        model="claude-opus-5-6",
        max_tokens=1024,
        fallbacks="default",
        messages=messages,
        betas=["server-side-fallback-2026-07-01"],
    )
```

When an earlier assistant turn contains a `fallback` block, which marks a handover between models, it goes back in `messages` with that block in place. After a fallback, later requests in that conversation can go straight to the fallback model for about 1 hour, which is called sticky routing.